The iMessage plugin, which bridges Claude Code to iMessage on macOS, supports group chats. For these conversations it uses mention patterns, which are the patterns that mark a message as addressed to Claude. The patterns are configurable, and their effect is that Claude responds in a group only when someone addresses it, leaving the rest of the chat unanswered.